A marketing manager at a restaurant group does not write database queries. She wants a chart of weekly sales updated and a new filter added to her team's dashboard, and she would rather describe the change in plain English than wait for an analyst.

The CorralData connector for Claude is built for requests like hers. According to its marketplace listing, it gives Claude both read and write access to CorralData boards, datasets and widgets, so Claude can change things as well as look at them. The listing names three groups of work: running and validating SQL (the language used to query databases), building and updating dashboards and data apps, and managing filters and schemas. All of it happens through natural language via AskCorral. She adds the connector from the CorralData page in the Claude marketplace and types what she wants changed.